**I've always thought of `/fork` in Claude Code as the command for a subagent that already knows everything we've discussed. A coworker says it's `/subtask`. Who's right?**

That depends on whether agent view is on. The thing you both mean is a forked subagent, one that inherits your entire conversation context where an ordinary subagent starts fresh. Normally you start it with `/subtask`, while `/fork` does something else: it copies the whole session into a new background session that runs beside the original. With agent view turned off, you are the one who's right, because `/fork` becomes the forked-subagent command and `/subtask` is unavailable. Where fork mode is on, Claude also spawns forked subagents by itself.